A few very long questions can weigh heavily on an agent's averages. When those were shortened on Humanity's Last Exam, a single Claude Opus 5.5 agent on the Claude API at `medium` effort spent 37% less and took 43% less time on average, against 9% and 14% on the median question. A lead agent with optional helpers showed no clear shift in score, and its median time stayed within 3%. The cause in Anthropic's runs was the elapsed-time sentence and clock.